**Q: Running channels with `claude -p`. Claude never asks multiple-choice questions or requests plan approval there. Is something broken?**

Nothing is broken. The `-p` flag runs Claude Code in non-interactive mode, and when you run channels that way, tools that need terminal input are disabled. Multiple-choice questions and plan mode approval are two examples. The purpose is to keep the session from stalling while it waits for input.

Channels are MCP servers, enabled per session with `--channels`, that push events such as chat messages, CI results, and monitoring alerts into Claude Code. They are in research preview. Events arrive only while the session is open, so an always-on setup runs Claude in a background process or a persistent terminal.